An underwriter has an applicant with thin financial records and no credit history, yet a long conversation told him a great deal about the business. His question is how that knowledge could count in a predictive model. Pacific Community Ventures (PCV), a Bay Area community lender, uses Claude for this qualitative side of lending. Chief Data Officer Sachi Shenoy told Anthropic in June 2026 that many applicants have sparse financials and no credit history, and that underwriters rely most on what they learn in conversation. PCV uses Claude to pull all of the qualitative signals out of an application and quantify them so they can feed its financial model. According to Shenoy, the model augments underwriters' decisions and "never replaces the human," because "These are decisions about a person, not a credit score."